**Fetching a destination's workspaces with curl and an API key**

With an API key in `ANTHROPIC_API_KEY` and a telemetry destination ID in `DESTINATION_ID`, one curl command against the Claude API fetches the first page of that destination's workspace list:

```bash
curl https://api.anthropic.com/v1/organizations/telemetry_destinations/$DESTINATION_ID/workspaces \
    -H 'anthropic-version: 2026-10-21' \
    -H "Authorization: Bearer $ANTHROPIC_API_KEY"
```

The command sets `anthropic-version` to `2026-10-21`, although this endpoint doesn't require that header. The operation being invoked is List Telemetry Destination Workspaces.